The page for Anthropic's webinar "Claude Code for State and Local Governments" opens with an argument about staffing. State and local agencies, it says, "don't have a shortage of engineering work — they have a shortage of engineers who understand the systems they inherited." Three examples support the claim: benefits eligibility running on COBOL, permitting running on aging .NET, and tax and DMV systems whose original authors retired "two budget cycles ago."